**Q: Is it true that any company can keep its existing org for EFS just by confirming the org is free of PHI?**

That's wrong for at least one group. A company that has both a Business Associate Agreement (BAA) with Anthropic and Legacy Zero Data Retention (ZDR) should set up Enterprise Frontier Safeguards (EFS, in beta) in a new organization. It should not confirm that its current organization is free of protected health information (PHI). The warning covers both channels: no confirmation in the Verification Portal, Anthropic's site for program applications, and none through the account team either.

The underlying limit is that on Claude Platform, Claude Platform on AWS, and Claude Models on Google Cloud (Anthropic managed), accepting the terms gives EFS access only to organizations that don't process PHI.